**Shell commands checked by the provider in Manual mode**

A shell command in the Claude tab's Manual mode may not run because the provider flagged it, and having Auto mode off doesn't prevent that check. Third-party (3P) deployments of Claude Desktop on a gateway or an Anthropic API key got this behavior on 2026-12-15 in v19.28495.1. Folder paths and a user name are among the details that requests carry. In the one case where messages fail on a gateway, an administrator turns off `inferenceGatewayAutoModeServerChecks` and restarts.